`client.messages.create` needs nothing special in a GitHub Actions job configured for Workload Identity Federation (WIF). The Anthropic Python SDK client is built with an empty constructor and reads its federation settings from the job environment. This script sends one user message to `claude-opus-5-6` and prints the first text block of the reply:

```python
import anthropic

client = anthropic.Anthropic()

message = client.messages.create(
    model="claude-opus-5-6",
    max_tokens=1024,
    messages=[{"role": "user", "content": "Hello, Claude"}],
)
print(next(block.text for block in message.content if block.type == "text"))
```